**Reading a trace of a declined approval in Claude Platform OAuth**

An engineer pulls three log lines for a customer who never finished linking for billing. The integration uses Claude Platform OAuth, which is in beta.

```text
1  backend  POST https://auth.claude.com/v1/oauth/par        -> request_uri received
2  browser  sent to https://auth.claude.com/oauth/authorize  (carries request_uri)
3  browser  back at redirect URI with: error=access_denied, error_description, state, iss
```

Line 1 is the pushed authorization request (PAR). The back end hands the authorization parameters to `auth.claude.com` and receives a `request_uri`. Linked billing requires this step (RFC 9126). The parameters include a PKCE challenge, because PKCE (RFC 7636) with `S256` is required on every authorization request. Omitting the challenge would have ended the trace here with `invalid_request`.

In line 2 the browser redirect uses that `request_uri`. Had it expired or been used already, `auth.claude.com` would have shown an error page and line 3 would not exist.

Line 3 arrives at one of the app's redirect URIs. Those URIs are part of the OAuth app registration, together with the client ID, name, logo and homepage, and that registration is how `auth.claude.com` identifies the product. `access_denied` is a standard OAuth 2.0 error. RFC 6749 covers error responses, the authorization code flow and the token endpoint. The error means the person declined or can't approve the request. The `iss` parameter is present even on this failure, since RFC 9207 (authorization server issuer identification) puts it on every redirect to the app.

No billing follows from this trace. If the link had succeeded, the back end would bill the customer while authenticated as the app's operator service account, a non-human account in the company's Claude organization.